# Questions and answers: reviewing and revoking shared Claude chats

**Are my chats with Claude visible to others if I do nothing?**
Chats are always private by default. To share one, you create a snapshot of the conversation and pass it along by direct link.

**Where can I see everything I've shared in one place?**
In the Shared chats modal, reached through Settings > Privacy > Your data by clicking "Manage" next to Shared chats. Each entry gives the chat's title, the date shared and its link. With no shared snapshots on your account, the modal reads "No shared content found."

**How do I take back access?**
There are two routes. From the Shared chats modal, click "Unshare" beside a listed chat, which revokes access to the last snapshot you shared. From inside the chat, click "Share" in the upper right corner, open the visibility dropdown and change "Public" to "Private" to disable the direct link. If "Share" isn't visible, the three-dot menu "···" next to the chat's title offers "Share session" or "Share chat."

**Which route fits which job?**
The modal suits a review of several chats, since it lists them together. The visibility dropdown suits a single chat that you already have open.

**One of my shared chats used an MCP integration. Did viewers see the tool data?**
No. For chats that use MCP (Model Context Protocol) integrations, the raw data retrieved from MCP tool calls is hidden in the snapshot and stays private.